**Raise the cap first, answer the call second**

A capped Claude Managed Agents session with async tools has run out of allowance, and a tool call is waiting for your reply. Hold that reply. Scripts paused for a lot of unread output, and any script that calls again after its first budget error, get ended by the server. They are kept only if the limit goes up or is removed before an open call on their thread receives a result, and your answer counts. On a thread running nothing but MCP Tasks, the server cancels the tasks and ends their scripts. The limit in question is the session's `budget`.